**My adapter writes each variant's averages into `Variant.metrics` so the hillclimb UI needn't compute them. Good optimization?**

It accomplishes nothing for per-example metrics. In the `hillclimb/v2` `state.json` schema, any metric that appears in `examples[].results` is derived by the UI from those rows, and a value for the same metric id in `Variant.metrics` is ignored. You can delete that step from the adapter.

```ts
metrics?: { [metric_id]: number }
```

The map, from metric id to number, exists only for summary-only metrics: figures that belong to the variant as a whole and have no per-example scores in the results. If `accuracy` is scored on every example, its displayed value comes from the rows whatever the map says.